**Writing Claude Code subagent hooks on Windows**

On Windows, a hook that validates a Claude Code subagent's tool calls is set up differently from the Bash scripts used on macOS and Linux, which have to be made executable with `chmod +x`. Write the hook script in PowerShell. Then go to the hook entry that names the script in its `command` field and add `shell: powershell` to it.